Switching a Claude API request from Claude Fable 5.1 to Claude Sonnet 5.6 without specifying a level moves the default from `high` to `medium`. The same drop occurs with Claude Opus 5.6 or Claude Haiku 5.5, whereas Claude Fable 5.2 keeps `high`. The setting in question is `effort`, which steers thinking depth. To raise or lower it in the middle of a conversation while the prompt cache stays valid, a developer uses per-message effort.